**A data engineer writes:** So here's my night. One enormous local session out of hundreds, read oldest first from the start, and the Claude Compliance API still answered `transcript_page_read_limit_exceeded` on page 40-something. My job rolls back and exits on errors like that. Is that right?

**Answer:** No, neither the rollback nor the exit is needed. When an oldest-first request to `GET /v1/compliance/apps/sessions/local/{session_id}/messages` returns this 400 error code:

1. Do not retry the request.
2. Keep the pages you already read for that session.
3. Record the session as incomplete.
4. Continue exporting everything else.
5. Contact your Anthropic representative with the `request-id` response header from the failed call.

The `request-id` is a header rather than a body field, so make sure your error logging captures it.